An administrator at a publishing house has just copied a long identifier from a cloud console and expects a form field or menu to enter it into. Claude has only said, "paste the Client ID when you have it."

That is the intended behavior of `/claude-for-msft-365-install:setup`, the wizard that configures the Claude Office add-in to call an organization's own cloud. The command tells Claude not to use the AskUserQuestion tool when capturing values such as IDs, URLs or secrets. Its reasoning is that AskUserQuestion is a choice picker, while the admin is holding a string. Claude asks for the value in plain words and reads it from the admin's next message, so she pastes the identifier and sends it. AskUserQuestion is kept for actual branch points, such as gateway vs Vertex or per-user vs org-wide.